Sessions that write data, use AWS services beyond S3 reads, or send `POST` calls to Google Cloud (predictions on Google Cloud's Agent Platform, for example) need the `read-only` block type left out on the self-hosted Agent Proxy for Claude Code. Name just the types whose calls they don't need, which is `secrets,credentials,compute,storage` for the remaining four. Sessions limited to BigQuery queries, Google Cloud `GET` reads, and S3 reads can run with every type blocked through `all`. The setting for these best-effort blocks is the environment variable `SELF_HOSTED_AGENT_PROXY_BLOCK_DANGEROUS_CLOUD_CALLS`.